Halfway through a long `if`/`elif` chain, a Python developer pauses. Her agent enters lab sample IDs into an instrument's desktop control panel, and she has been hand-writing a branch for every click, keystroke and screenshot request, plus code to package each reply.

For computer use, the Claude Platform feature that lets Claude operate a desktop, the recommended starting point in Python and TypeScript is the SDK's computer toolset class. The class parses each action that Claude requests and builds its result, which are the two jobs her chain was doing by hand. It is in beta, although the computer toolset in the API (`computer_toolset_20260801`) is generally available. Her application still provides the sandboxed desktop and executes the actions, since computer use is client-side. The class is documented at `https://platform.claude.com/docs/en/agents-and-tools/tool-use/browser-use-sdk.md`.